Where a person signed up decides where they end their paid Claude plan. Someone who subscribed on an iPhone through Claude for iOS follows the iOS cancellation steps, someone who subscribed through Claude for Android follows the Android steps, and someone who paid on claude.ai or in Claude Desktop uses the web and desktop steps. The timing is open: Claude Pro, Max, and Ultra subscriptions can all be cancelled whenever the subscriber chooses, as long as the cancellation goes through the original sign-up platform.